**Reference card: compatibility and cost for Linked billing requests**

Linked billing lets an app bill Claude API requests to an organization that a customer has linked to it. This card collects what to confirm before sending the first billed request.

**Availability.** The feature is in beta on the Claude API. Claude Platform OAuth is a Beta Service, meaning prerelease software: endpoints, parameters and behavior can change during the beta, and it might not be suitable for production use.

**Beta header.** The value is `user-profiles-billing-2026-10-01`. Only requests that send `billing_policy` need it.

**Supported models, by family.**

| Family | Model IDs |
| --- | --- |
| Fable | `claude-fable-5-2`, `claude-fable-5-1`, `claude-fable-5` |
| Mythos | `claude-mythos-5-2`, `claude-mythos-5-1`, `claude-mythos-5`, `claude-mythos-preview` |
| Opus | `claude-opus-5-6`, `claude-opus-5-5`, `claude-opus-5`, `claude-opus-4-8`, `claude-opus-4-7`, `claude-opus-4-6`, `claude-opus-4-5-20251101` |
| Sonnet | `claude-sonnet-5-6`, `claude-sonnet-5-5`, `claude-sonnet-5`, `claude-sonnet-4-6` |
| Haiku | `claude-haiku-5-5`, `claude-haiku-4-5-20251001` |

Two of the 20 IDs end in a date, `claude-opus-4-5-20251101` and `claude-haiku-4-5-20251001`, so copy those in full.

**Cost while testing.** Trial requests are paid requests. A test user is a person you name on the app's **Test users** list so that they can link before launch, and Anthropic charges that person's organization for the requests you bill to it, just as it would charge any customer. Everyone who links while the app isn't live must set a monthly spend cap of $50 USD or less.